An amateur astronomy club has Claude fetch star-catalog files in a browser, and the club's developer notices that the state report never says where a file landed. The agent uses the beta browser toolset in the Anthropic Python SDK.

A download's `path` appears in the state report only when two things are true together. The file policy's `expose_download_paths` option (`exposeDownloadPaths` in TypeScript) must be true, and the file must be inside the policy's download directory. If the option is false, or the browser saved the file somewhere else, the path is left out.

Failures deserve the same care. When the driver reports a `download_failed` state change, it should fill `error` with a fixed phrase, for example "download did not complete". Copying an exception's text into that field is risky, because the text can contain the file path or the URL.